Reviewing a pull request for a furniture maker's assembly-manual translator, an engineer notices that the rule granting Claude access checks who the pod is but not whom its token was issued for. The author considers that enough.

It leaves a gap. In Workload Identity Federation (WIF) on self-managed Kubernetes, a federation rule matches the tokens that can be exchanged for an Anthropic access token. A rule with no `audience` matcher also matches the cluster's default-audience tokens, which every pod already has projected. Always require `audience` on the rule and set the same value on the pod, so that Anthropic rejects default-audience tokens.

The rule's `match` block:

```json
"match": {
  "subject_prefix": "system:serviceaccount:manuals:translator",
  "audience": "https://api.anthropic.com"
}
```

The pod's projected volume source:

```yaml
- serviceAccountToken:
    audience: https://api.anthropic.com
    expirationSeconds: 600
    path: token
```